**How can I recognize which key a response is about?**

I know my Claude API keys by how the string starts and ends, not by their IDs. After disabling one, is there anything in the response I can match against?

Look at `partial_key_hint`. The `BetaAPIKey` object returned by the beta Disable API Key endpoint includes this field, which is a partially redacted hint for the key. It looks like this:

```json
"partial_key_hint": "sk-ant-api03-R2D...igAA"
```

Since the value is redacted, it helps you recognize a key but is not the full key string. The field can also be `null`, so your code should allow for a missing hint. The object's `id` and `name` fields identify the key as well.